**Troubleshooting: the Anthropic PHP SDK repository has no steps for upgrading to version 1**

*Symptom.* You maintain a PHP application that uses the Anthropic PHP SDK, the software development kit kept in the GitHub repository `anthropics/anthropic-sdk-php`. You want to move the application to version 1 of the SDK, so you open the repository's page titled "Migration guide". It holds one sentence and a link, with no instructions for changing your code.

*Cause.* Nothing is missing from your copy of the repository. That page is only a pointer. Its single sentence tells readers who are upgrading to version 1 of the SDK to follow the migration guide in the Claude API docs, which is where the upgrade is documented.

*Fix.*

1. Follow the link on the repository's "Migration guide" page, or go to the Claude API docs directly.
2. Open the migration guide there.
3. Upgrade your PHP application to version 1 by following that guide.

*A point of confusion.* Two documents share the name "migration guide". The one inside `anthropics/anthropic-sdk-php` redirects you and contains no upgrade steps of its own. The one in the Claude API docs is the guide to follow. If a colleague says to read the migration guide for version 1 of the PHP SDK, the second document is the one that you need.